Strategic Fit Analysis in S&P Global's Corporate Development tear sheet is a work of synthesis: the tear-sheet skill in anthropics/financial-services tells Claude to combine relationship data with the business overview of the target company and draw connections between them. How specific it gets depends on the user. When the user has said who the acquirer is, the analysis is tailored to that acquirer. Otherwise it is written "generically but still analytically."